**Does Claude's custom data retention apply to Cowork scheduled tasks now?**

For most of them, yes, provided your organization is on an Enterprise plan. Anthropic announced in its Claude changelog on December 8, 2026 that custom data retention periods on Enterprise plans now cover most Claude Cowork scheduled task runs. A custom data retention period is a length of time that an organization sets, after which covered data is deleted. The announcement says "most" runs, so the coverage should not be read as including every scheduled task run. Anthropic refers readers to its Help Center for details on what is deleted.